**In this file** is a switch under **Auto-open Claude** in the settings of Claude for M365, Anthropic's add-in for Office. Once the user has signed in or connected and the chat has opened, it shows the open file's value of `Office.AutoShowTaskpaneWithDocument`, the setting that asks Office to open the Claude task pane with the document. Switching it off stores `false`, which is Microsoft's documented way to disable automatic opening. It remains off until someone switches it back on, which stores `true`. A change in either direction takes effect only after the file is saved.